The read-before-edit check in Claude Code, which required a file to be read before the Edit tool changed it, was relaxed in version 2.1.160. Single-file commands using any of these now satisfy the check:

```
grep
egrep
fgrep
```

Edit therefore no longer requires a separate Read after a file has been viewed with `grep`. The condition stated is that the command covers a single file.